**Choosing the key and the bytes when verifying a transparency log checkpoint**

Checking a signed checkpoint from the Access Transparency transparency log, a beta feature of Anthropic's Compliance API, raises two questions: which bytes were signed, and by which key. The signed message is everything ahead of the blank line, counting the newline that ends the last body line. That span is called the note body. For the key, the verifier base64-decodes the value at the end of a signature line, treats everything after byte 4 as the signature, and looks up the leading 4 bytes in the set from `GET /v1/compliance/transparency_log/keys`. Those 4 bytes are the `key_hash`.